**Q: A teammate says a few lines of explanation around Claude's JSON are harmless. Is there a real case where it hurts users?**

Yes, and the Claude Academy course "Claude with Google Cloud's Vertex AI" gives one. Picture a web app that generates AWS EventBridge rules. A user types a description such as "Rule to monitor EC2 instances", clicks Generate and expects clean JSON to copy and use immediately. If Claude returns that JSON inside a markdown code block with an explanatory header and footer, "copy all" no longer works, because it grabs the commentary too. The user has to select just the JSON portion by hand. An app like this needs Claude's raw structured output with nothing around it.